Neither `files` nor `generated_files` in a Claude Compliance API chat message lists a file that stays inside a cloud session, such as an intermediate file that a script writes. No endpoint downloads those files either. A similar limit applies to network use in a Claude Enterprise chat that continues in the cloud: no endpoint lists the connections the session attempts, and network activity is visible only through the tool calls and results that the endpoints return.